**Showing the amount spent at the moment of a pause**

A travel-planning app lets each itinerary job spend up to a fixed amount. When a job stops at its limit, the app emails the operator the total spent. The developer currently makes an extra request for that total after every stop.

With Claude Managed Agents, a client reading the session's stream already has the figure. When a session with a budget pauses at its cap, a `session.usage` event always comes immediately before the `session.status_idle` event that carries `stop_reason: budget_reached`. That event is a snapshot of the session's cumulative usage and tracked list cost, including `list_cost` as `{amount, currency}`, rounded to the nearest cent.

The app can keep the latest `session.usage` event and read it when the idle event arrives. It must read the session stream for this, because child threads' own streams do not carry `session.usage`.